An app using the Zoom Video SDK for Web can be notified when the chat privilege changes during a session. The notification carries a value of type `ChatPrivilege`, which the handler reads from the payload field `chatPrivilege`. In the events reference that ships with the partner-built Zoom plugin for Claude, the event to pass to `client.on` for this purpose is `chat-privilege-change`.

```javascript
client.on('chat-privilege-change', (payload) => {
  console.log(payload.chatPrivilege);
});
```